An engineering manager has to sketch, on one slide, the steps a feature passes through once AI agents write the code, with a rough duration for each. Anthropic's 2026 Agentic Coding Trends Report supplies such a list. It describes an eight-stage agentic software development lifecycle (SDLC), taking hours to days per cycle:

1. Express intent (minutes)
2. Agent understands (seconds)
3. Agent implements (minutes)
4. Agent tests and documents (minutes)
5. Human review (minutes to hours)
6. Deploy and ship (minutes)
7. Monitoring and observability (continuous)
8. Learn and iterate (ongoing)

Among the first six stages, human review is the only one whose estimate reaches hours. The report explains the short cycle by agent-driven implementation, automated testing and inline documentation. The manager should label the durations as Anthropic's figures from that report.